To stand in for Claude when testing a connector's upload with curl, the first call has to describe a real file and declare that the client supports file transfers. The description is the `file` argument: `id`, `name`, `mimeType`, the true `size`, and `digest` when the schema demands it. The declaration of both directions of the experimental `io.modelcontextprotocol/files` MCP extension sits in `io.modelcontextprotocol/clientCapabilities`, one of three keys in `params._meta`:

```json
"_meta": {
  "io.modelcontextprotocol/protocolVersion": "2026-07-28",
  "io.modelcontextprotocol/clientInfo": {"name": "test", "version": "1"},
  "io.modelcontextprotocol/clientCapabilities": {"extensions": {
    "io.modelcontextprotocol/files": {"upload": {}, "download": {}}}}}
```